On Claude Platform, structured outputs tie the shape of Claude's reply to a schema. The developer writes a JSON schema, meaning a description of the fields and types that the JSON should have, and includes it in the request. Claude's response then follows that schema. The feature is stable. A schema that names `status`, `data`, `errors` and `metadata` fields, for instance, asks Claude for a JSON body with those four parts.